**Acceptance criteria for ticket: enable `EagerInputStreaming` on the `write_report` tool**

*Scope.* The service uses the Claude API Go SDK and its streaming tool runner, a beta feature created with `client.Beta.Messages.NewToolRunnerStreaming`. The runner builds each message and runs its tool calls. The ticket sets `EagerInputStreaming` on one of the runner's tools. The handler is the Go code that receives a tool's input when the tool is called.

```go
runner := client.Beta.Messages.NewToolRunnerStreaming(tools, anthropic.BetaToolRunnerParams{BetaMessageNewParams: params, MaxIterations: 5})
```

The work is accepted when all of the following hold.

1. `write_report` is still a member of `tools`, the `[]anthropic.BetaTool` given as the first argument. The second description below is an addition and does not replace this entry.
2. `params.Tools` contains a `BetaToolParam` for the same tool, with the `EagerInputStreaming` field set.
3. That `BetaToolParam` takes its values from the tool's own `Name()`, `Description()` and `InputSchema()`.
4. The handler examines its input before using it. The runner does not validate input against the schema, so a handler that trusts `InputSchema()` to have been enforced fails review.
5. A unit test gives the handler an input that breaks the schema, for example one with a required value missing, and shows that the handler's own check catches it.

*Reviewer guidance.* Criteria 1 to 3 can be confirmed by reading the setup code, where the tool should appear twice: once as a `BetaTool` and once as a `BetaToolParam`. Criterion 4 is the easiest to overlook, because passing `InputSchema()` along looks like protection even though no validation takes place in the runner.